The Configuration Interaction Audit, stage 3 of the attack-surface-analysis skill in the Claude Security plugin for Claude Code, sets three working rules for Claude as it looks for dangerous combinations of runtime options. Each finding has to be proven with a recorded trace. Proposed fixes should reject inconsistent configurations at load. Network access is ruled out completely, in the words "Never reach out to the internet for any reason."